**I assumed Zoom's `mail:write:admin` unlocks extra email endpoints that plain `mail:write` can't call. True?**

No. In Zoom's classic OAuth scopes, as listed in the Zoom plugin's reference in the anthropics/knowledge-work-plugins repository, `mail:write` and `mail:write:admin` are associated with the same set of APIs. Both cover creating, sending, updating and deleting emails. Both cover creating, updating, sending and deleting draft emails, and updating and deleting email threads. The two batch operations, "Batch modify the specified emails" and "Batch delete the specified emails", appear under each scope, as does moving an email or a thread into or out of the TRASH folder. What separates them is reach: `mail:write` applies to the user's own mailbox, and `mail:write:admin` applies to all mailboxes under the account plus account-level settings.